An eval's noise floor is the amount its score can move by chance, with no real change behind the movement. In hill-climbing a Claude-powered app (rounds of changing the app and rerunning a fixed eval), the floor separates the changes worth a round from those that are not. A change with an effect smaller than the floor gets kept or reverted largely by luck. The floor comes down when the eval runs more reps, which are repeated runs of each case, or when more cases are added.